**How to create a web research agent with `ant` flags**

These steps use Anthropic's `ant` CLI to define an agent in the beta Managed Agents API, running on `claude-opus-5-6`.

1. Set the simple fields. A scalar such as the agent's name goes straight into its flag: `--name "Research Agent"`.
2. Set the model. It is a structured field, so supply either strict JSON or relaxed YAML, which allows unquoted keys: `--model '{id: claude-opus-5-6}'`.
3. Add the built-in toolset `agent_toolset_20260401` with `web_fetch` and `web_search` enabled, since research needs the web.
4. Add a second `--tool` for a custom tool. The flag is repeatable, and every occurrence appends one element to the array. `--event` and `--message` build arrays the same way on the commands that take them.

```sh
ant beta:agents create \
  --name "Research Agent" \
  --model '{id: claude-opus-5-6}' \
  --tool '{type: agent_toolset_20260401, default_config: {permission_policy: {type: auto}}, configs: [{name: web_fetch, enabled: true}, {name: web_search, enabled: true}]}' \
  --tool '{type: custom, name: search_docs, description: Search the docs, input_schema: {type: object, properties: {query: {type: string}}}}'
```

The resulting tools array has two entries: the toolset and `search_docs`. When adapting the command for an agent that has no use for the web, change both `web_fetch` and `web_search` to `enabled: false`.

Keep both tools in flags if you use flags for tools at all. When a request body also arrives on stdin, a `--tool` flag replaces that body's `tools` array completely and does not append to it.